**SEP-2549 and implementation complexity**

SEP-2549 (created 2026-04-09), the Model Context Protocol (MCP) proposal for a time-to-live (TTL) on list results, aims to cut implementation complexity. Without a TTL, clients and servers both have to implement infrastructure for subscribing to and delivering notifications. The burden reaches even simple servers whose feature lists change infrequently or never: if they want clients to stay current, they must still support the notification machinery. The proposal presents a TTL field as a minimal, backward-compatible change that addresses this.